The backlog of a podcast-transcription startup had a ticket titled "install SPIRE so the summarizer can call Claude." The summarizer runs as pods on a Kubernetes cluster that the team manages itself, and nothing else there needs SPIRE, the open-source reference implementation of the SPIFFE workload identity standard.

The ticket can be closed. Workload Identity Federation (WIF) on Claude Platform lets workloads authenticate to the Claude API with short-lived identity tokens from the team's own identity provider. For a self-managed Kubernetes cluster, those tokens can be the cluster's native projected service account tokens. This is the WIF route for a cluster without SPIRE, where no JWT-SVIDs (the signed JSON Web Tokens that SPIRE issues) are available.

If the cluster did run SPIRE Agent, the summarizer could present a JWT-SVID instead. Since it does not, the team follows the WIF setup for Kubernetes.